When traffic spikes, an interior-design chat service hands conversations begun on Claude Mythos 5.2 to a different model. Afterwards the responses list earlier reasoning as unusable, and the team lead asks whether this is a defect, a charge or a coming outage.

Under preserved thinking, each `thinking` block's `signature` records the model that produced it, and a model check decides whether the current model can read the block. If it cannot, the response carries `model_binding_mismatch` entries. These entries are expected and unbilled, they have not caused a 400 in any test to date, and they do not indicate a bug in the app's history handling.

The switch does have a cost: that reasoning is lost. Count these entries apart from `prefix_binding_mismatch` entries, which point to edited history, and state the number when reporting on the service.